**An old `axt-verify` binary is sitting on our audit host. Which leaf formats can it handle?**

That depends on when it was released. `axt-verify` is Anthropic's open-source verifier for the Access Transparency transparency log, which is in beta. A leaf is the log's entry for one event, and a leaf version is the fixed set of fields in that entry. Any given release can rebuild only the versions that were already defined when it shipped.

| Leaf version | Releases that rebuild it |
| --- | --- |
| `0x01` | Every release |
| `0x02` | `v0.2.0` and later |

So a binary older than `v0.2.0` handles `0x01` leaves and nothing else, while `v0.2.0` or newer handles both.